"Tool not found" errors are a risk for any Agent Skill (a package of instructions for Claude, written in `SKILL.md`) that relies on tools from an MCP server. MCP stands for Model Context Protocol. The way to avoid these errors is to state, in every reference, which server the tool belongs to: write the server name, then a colon, then the tool name. The result is the fully qualified tool name, whose pattern is `ServerName:tool_name`. A table-schema tool on a server called `BigQuery` would be written like this:

```markdown
Use the BigQuery:bigquery_schema tool to retrieve table schemas.
```